**The `approved` map and the `closed` set (Claude Managed Agents, Rust SDK)**

`approved` is a `HashMap` keyed by `call.id` that holds custom tool calls waiting for the server's confirmation echo. `closed` is a `HashSet` of call IDs that already have a result. A Rust loop for Claude Managed Agents (beta) needs the set because the server's result can arrive before the call itself. `Event` aliases `BetaManagedAgentsStreamSessionEvents`.

```rust
let mut approved = std::collections::HashMap::new();
let mut closed = std::collections::HashSet::new();

// Inside the match on each event, with this arm before the other custom tool arm:
Event::AgentCustomToolUse(call) if closed.contains(&call.id) => {}
Event::UserCustomToolResult(result) => {
    approved.remove(&result.custom_tool_use_id);
    closed.insert(result.custom_tool_use_id);
}
```